**The `anthropic-version` header on Update Workspace Member**

`anthropic-version` is an optional string header on the Claude API's Update Workspace Member endpoint, which changes a user's workspace role. The endpoint's reference example sends it with the value `2026-10-21`, next to the `Content-Type` and `Authorization` headers. In a curl command, the header is written as:

```bash
-H 'anthropic-version: 2026-10-21'
```